A developer at a translation agency is connecting a log viewer that will display activity records from the agency's Claude Enterprise organization. The viewer's setup guide asks for a "Compliance Access Key," and he has been hunting for it as if it were a separate kind of credential.

It isn't separate. "Compliance Access Key" is a second name for an Enterprise Admin API key that holds only Compliance API scopes. The Compliance API is the API through which a program reads activity records, and scopes are the permissions selected when the key is created.

Order matters here. The Compliance API must be enabled first, and only then is a key with Compliance API scopes created. After that, a primary owner or organization owner opens **API** under **Organization settings** in claude.ai, clicks **Create key**, and selects only Compliance API scopes. The resulting key is what the viewer asks for.